To separate must-have assets from nice-to-have ones, a campaign brief from Anthropic's Marketing plugin assigns a priority to every piece of content that the campaign requires. Alongside that priority, each asset, whether a blog post, email, ad creative, or landing page, has a name, a type, a short description of its contents, and a suggested timeline for creating it. The campaign-plan skill gathers this inventory under the heading Content Pieces Needed.